KMS permissions for a specific key are an extra requirement when you attach a customer-managed key to an Enterprise Frontier Safeguards workspace on Claude Platform on AWS (beta). Your IAM principal needs them on top of the `aws-external-anthropic` actions and the two STS actions, `sts:GetWebIdentityToken` and `sts:TagGetWebIdentityToken`. Attaching a key is permanent and turns off some features, so review its limitations before saving.